**Q: A teammate's request body has `{ "type": "wait_20261101", "name": "wait" }` in `tools`. I figured Anthropic's servers pause for a while when Claude calls it. Is that right?**

No, the waiting happens in your application. That entry is the wait tool, and it has to be declared in `tools` when you use async tools on the Claude Messages API, the feature where a slow call is first answered with `status: "running"` and completed later.

Claude calls `wait` when it has nothing else to do or say until a result arrives. Your application is the one that answers the call, so you control how long the pause lasts. When the slow tool finishes, you answer `wait` with a `tool_result` such as "A result arrived." and send the slow tool's result with it.